Scrolling through results for a wedding-planning site's Claude-powered seating-chart helper, a developer finds a dozen zeros with no model reply behind them. The Claude API calls had failed, and the test script scored the silence as wrong answers.

In an eval, a failed call and a bad answer are separate outcomes. The result row for a case whose API call failed must show `status: error` and not `grade: 0`. Means in the Claude API skill's eval workflow are taken over repetitions whose status is ok, so a correctly marked error stays out of the score.

The check belongs before the paid run: she induces an API error on purpose, then reads the row that the runner wrote. If it says `grade: 0`, she fixes the runner and repeats the test until `status: error` appears.